A tabletop role-playing publisher wants Claude to write a full campaign book, roughly 100K tokens long, in a single response. Its developer built the generator on Claude Haiku 4.5 (`claude-haiku-4-5`) and has been requesting chapters one at a time and gluing them together.

The obstacle is max output, the largest number of tokens a model can produce in one response. Claude Haiku 4.5 stops at 64K, the only current Claude model with that figure. Every other current model allows up to 128K output tokens, which covers a 100K-token book. The developer can switch to `claude-haiku-5-5` to stay with Haiku, or to any current Fable, Opus or Sonnet model, such as `claude-sonnet-5-6`. The three Mythos models (`claude-mythos-5-2`, `claude-mythos-5-1`, `claude-mythos-5`) also allow 128K, but they are for verified organizations only.